# Questions and Answers: Finding a Firestore Plugin for Claude

**Does the Claude plugin marketplace list a plugin for Firestore?**
Yes. The marketplace on claude.com includes a plugin named Firestore Native.

**What does Firestore Native let a user do?**
According to its marketplace listing, the plugin lets a user connect to Firestore and interact with it. The listing's exact wording is "Connect and interact with Firestore databases, collections, and documents."

**Is the plugin described only in terms of whole databases?**
No. Databases are one of three things that the description names. Collections and documents are the other two, so a person who wants to work with a Firestore collection or a Firestore document is within the plugin's stated scope.

**Does the listing carry a mark from Anthropic?**
It does. Firestore Native is labeled "Anthropic verified" in the marketplace.

**How many installs did the listing show?**
The Firestore Native page displayed 409 installs at the time it was recorded.

**Where is the Firestore Native page?**
The plugin's page is `https://claude.com/marketplace/plugins/firestore-native`, in the plugins area of the claude.com marketplace.